# Troubleshooting: `task output swap refused` in Claude Code

**Symptom.** A Bash tool result in Claude Code begins like this:

```text
task output swap refused (tasks dir moved or linked): /private/tmp/claude-501/-Users-you-my-project/1f0e62dc-4b0a-4f5e-9c2d-8a7b6c5d4e3f/tasks/b7k2f9m3q.output.
```

**Cause.** Bash output is stored in a file under Claude Code's temp directory. On every open, Claude Code confirms that no symbolic link, additional hard link, or relocated directory redirects the path. This message reports that the confirmation failed, so the read or write was refused.

**Reading the reason.** The parenthesized phrase names the failed check. Besides `tasks dir moved or linked`, you may see `output symlink was re-pointed`, `output file identity changed`, or `not a regular file`. All of them mean that something at or along the output path is no longer the file Claude Code created. Some reasons add a `To recover:` sentence and others don't.

**Fixes.**

- Upgrade to v2.1.260 or later. Earlier versions sometimes displayed the refusal with no link or moved directory present.
- Restart Claude Code with the environment variable `CLAUDE_CODE_TMPDIR` pointing at a fresh directory.
- As an alternative, inspect your project's directory under the temp directory, which is `/private/tmp/claude-501/-Users-you-my-project` in the message above. If it is a symbolic link, or a directory that shouldn't exist there, delete that entry and restart. For a link, remove the link itself and leave its target alone.

**If it keeps coming back.** Some process is replacing, linking, or removing entries under the temp directory during the session. Set `CLAUDE_CODE_TMPDIR` to a location that nothing else manages, then restart Claude Code.